**The find agent is tuned for recall**

The find agent in the Claude Cookbook vulnerability detection pipeline, which runs `claude-opus-4-7` through the Python Claude Agent SDK, searches C source for memory-safety bugs and is tuned for recall. As a result, its output usually contains duplicates, meaning one root cause reached from two paths, and occasionally a finding that doesn't hold up. The pipeline does not treat this raw output as final. A separate triage step follows and acts as the filter.